Two to three sentences are allotted for telling buyers about an unnamed company in a sell-side teaser. They cover three things: the company's activity with its name left out, its standing in the market (phrased, for example, as "a top-3 player in..." or "a leading provider of..."), and its geography, kept region-level and never city-specific. This is the Company Description part of the page drafted by the teaser skill in the Investment Banking plugin of Anthropic's anthropics/financial-services repository.